Coming back to a half-read local session transcript on a later run means starting that session over in the Compliance API. If a 503 interrupted the export and the job retries later, it should omit the `page` parameter on the local session messages endpoint. The reason is a time limit: the clock starts at the walk's first page, not the most recent one, and the messages page cursor expires 24 hours after that point.